**Which Anthropic headers go on a Get Agent call on Bedrock?**

The Get Agent (Amazon Bedrock) endpoint of the Claude API beta, which retrieves a Managed Agents agent with `GET /anthropic/v1/agents/{agent_id}`, accepts two such headers, and both are marked optional. The first is `anthropic-version`, a string. The second is `anthropic-beta`, an array of `AnthropicBeta` values.

In the documented curl example they are set like this:

```bash
-H 'anthropic-version: 2026-10-21' \
-H 'anthropic-beta: managed-agents-2026-04-01'
```

So the example pairs the version `2026-10-21` with the beta value `managed-agents-2026-04-01`. These two headers are separate from the AWS credentials that the same example uses to sign the request.